**Q: Planning to prototype against the Claude Messages API, then rebuild on Claude Managed Agents. Could my model lose effort support in the switch?**

On the Claude API, no. Effort, the parameter that governs how many tokens Claude spends on a response, has the status Available for an identical set of 19 models in both products:

- **Haiku:** Claude Haiku 5.5
- **Sonnet:** Claude Sonnet 4.6, 5, 5.5 and 5.6
- **Opus:** Claude Opus 4.5, 4.6, 4.7, 4.8, 5, 5.5 and 5.6
- **Fable:** Claude Fable 5, 5.1 and 5.2
- **Mythos:** Claude Mythos Preview, plus Claude Mythos 5, 5.1 and 5.2

That match describes the Claude API itself. Other platforms, such as Amazon Bedrock, have their own model lists. Also expect the default level to differ between the two products for some models.